# Worked example: piloting Claude Desktop on 3P with Amazon Bedrock and Intune

An administrator is deploying Claude Desktop on third-party (3P), the mode that routes inference through a configured provider. The provider is Amazon Bedrock, and devices are managed with Intune, a mobile device management (MDM) tool.

**Trial.** She first sets up a single machine. It offers the full Claude Desktop experience: the Claude and Code tabs, file creation, multi-step research, and sub-agent coordination, with Unified Claude combining chats and longer tasks.

**Rollout.** She reviews system requirements and device readiness, prepares Amazon Bedrock, and allows the required hosts through the firewall. Had she planned to use the Enterprise Admin Console, its sign-in and configuration hosts would need to be allowed as well. She then delivers the configuration through Intune, installs the app on users' devices, and verifies the deployment.

**Keeping devices in 3P mode.** Users can't edit what Intune delivers, but signing in to claude.ai would switch them to standard Claude Desktop. On version 2.37337.0 or later, they could also move the device to the configuration of any organization they sign in to that uses the admin console. She blocks both routes by restricting devices to Claude Desktop on 3P in the MDM profile.

**Telemetry.** She leaves crash reports and product analytics on. They reach Anthropic scrubbed of conversation and user data, and configuration keys could disable them fully. Separately, she exports session activity to the team's OpenTelemetry collector without opting in to prompt and tool content, which keeps the metadata-only default. She notes two additions: skill scanning, if turned on, adds scan result records whose summaries can quote the skill or plugin, and Claude Desktop 20.3155.0 or later adds users' ratings of Claude's replies along with their comments.